A meetup organizer is running a live demo tomorrow and dreads a room staring at empty tables while agents work. The presenter notes for Anthropic's Research Desk workshop, built on Claude Managed Agents, advise prepping the night before so that the slow parts become invisible.

First he creates the agent and staffs the desk from the **Setup** tab. Then he runs:

```bash
npm run seed -- NVDA AMD --reset
```

The seed script works with the workshop's TODO stubs unfilled, so a fresh clone is fine. It analyzes the two tickers and leaves a finished session in the Claude Console, rows in **Scorecards** and notes in **Memory**. It also discards uncommitted code changes in the `research-desk` directory. Afterwards he restarts `npm run dev` and bookmarks one seeded session's Console URL.